**Glossary: five names that matter for removed request parameters in `anthropic` Python SDK 1.x**

Two families of request parameters break on the way from 0.x to 1.x: the sampling arguments, and `output_format` when its value is a raw dict or TypedDict.

**Sampling arguments.** `temperature`, `top_p` and `top_k`. They have left the 1.x Messages method signatures and are normally deleted.

**`extra_body`.** A dict merged without alteration into the request JSON. It carries a sampling setting on an ordinary call when the code sends API version `2023-06-01`, pins a model that accepts the setting and depends on it:

```python
client.messages.create(..., model="claude-sonnet-4-6", extra_body={"temperature": 0.2})
```

**`params`.** The per-request dict in `messages.batches.create()`. Its TypedDict has dropped the three sampling keys, so a type checker reports them, but the SDK still forwards such a key when the code runs. A setting that qualifies to stay is left in `params`, with no `extra_body` involved.

**`output_config`.** The home of a JSON schema given as a dict. The schema goes under the `format` key, and if the call already passes `output_config` (for `effort`, say) the key is merged into that dict:

```python
client.beta.messages.create(..., output_config={"format": {"type": "json_schema", "schema": Order.model_json_schema()}})
```

Here `Order` is a Pydantic model.

**`output_format`.** In 1.x this argument takes a type only. `output_format=Order` needs no edit on the `parse()`, `stream()` and `tool_runner()` helpers or on the non-beta `messages.count_tokens()`. The exception is `beta.messages.count_tokens()`, which only ever accepted the dict form and no longer has the parameter.